**`text_editor_20241022`**

`text_editor_20241022` is a version of the text editor tool in the Claude API beta Messages endpoint (POST `/v1/messages`). Its definition sets `type` to `"text_editor_20241022"` and `name` to `"str_replace_editor"`. The model calls the tool by that name, and `tool_use` blocks for this version identify it as `str_replace_editor` too.

```json
{"type": "text_editor_20241022", "name": "str_replace_editor"}
```